# Pull request: build failed `tool_result` blocks by hand

**Area:** Python service that calls the Claude Messages API with async tools, where a custom tool's call can first get a running result (`status: "running"`) and a final result later.

**Problem**

When a backup snapshot failed, the API rejected our request with a 400 `invalid_request_error`: `` `status` and `is_error` cannot be sent together ``. We produced the block with an SDK helper that fills in `is_error`, and then added `status` to it. Successful snapshots broke too, since `is_error: false` still counts as sending the field.

**Change**

The helper call is gone, and this function writes the block directly:

```python
def snapshot_failed(call_id, reason):
    return {
        "type": "tool_result",
        "tool_use_id": call_id,
        "status": "failed",
        "content": [{"type": "text", "text": reason or "Snapshot failed; no reason was recorded."}],
    }
```

**Notes for reviewers**

- `status: "failed"` alone marks the failure. The dictionary has no `is_error` key at all.
- The fallback sentence is deliberate. A failed result whose `content` is missing or empty gets ``content cannot be empty if `is_error` is true``. The message mentions `is_error`, but the check covers `status: "failed"` equally, so the block always states what went wrong.
- I removed the disk-usage chart that the old path attached. With `status: "failed"` or `is_error: true`, every block in `content` has to be text. An image, or any other block type, triggers ``all content must be type `text` if `is_error` is true``. The numbers from the chart now go into `reason`.